A document-search vendor runs Claude on several clouds. Its developer must keep clients who qualify for zero data retention (ZDR) apart from those who don't, for the models that its ZDR terms cover, and he hoped one mechanism would work everywhere.

The unit of separation depends on the platform, with one unit per group:

| Platform | Separate by | Send the Anthropic account team |
| --- | --- | --- |
| Claude API, Claude Platform on AWS, Claude Models on Google Cloud (Anthropic managed) | Workspace | |
| Amazon Bedrock | AWS account | Each group's account IDs |
| Claude Models on Google Cloud (Google managed) | Google Cloud project | Each group's project numbers, saying which group each serves |
| Microsoft Foundry | Azure subscription | Each group's subscription IDs |

On Microsoft Foundry, he places eligible clients in a subscription that has Legacy ZDR, Anthropic's name for a ZDR arrangement that an organization might already hold.